**Six tools, all called every time. Would deferring them help?**

*My invoice pipeline on the Claude API has six tools, and each request uses the full set. I read that tool search cuts context usage and wondered whether to add it.*

Stay with standard tool calling, where all definitions are sent up front with no search step. The tool search tool pays off by loading only the few tools a request needs, and your requests need all of them. Plain tool calling is the better fit when you have fewer than 10 tools, when every tool is used in every request, or when your definitions are small, meaning less than 100 tokens in total. Your pipeline matches the first two. Reconsider if it reaches 10 or more tools or more than 10k tokens of definitions.